Marcus maintains a desktop assistant that connects to Model Context Protocol (MCP) servers. He has drafted notes on how an application like his should treat a document that a user selects for a tool, and he wants to bring them to a group that writes rules on that subject.

His notes fit the specification scope of the MCP File Uploads Working Group. The group's specification work consists of SEPs, the proposals for changing the specification, that define three things:

- Declarative file input descriptors on tool input schemas and on elicitation request schemas (the schemas a server uses when asking the user for input).
- The wire encoding for file content.
- Host-side handling requirements.

Marcus's topic is the third item, since his assistant is a host. The anchoring proposal, SEP-2356, is listed as Draft.